**One session, a different inference location**

A Claude Managed Agents agent can have the location of its model inference fixed at creation time, and an individual session can override that choice for itself. Both options date from August 7, 2026. A team can therefore define the location once on the agent and depart from it for a single session when needed. The field is named `inference_geo`, and at agent creation it is placed within the `model` object.